Your customer doesn't have to fill in your organization ID or their own user profile ID when setting up a customer-held Amazon S3 bucket for Enterprise Frontier Safeguards (EFS), because the commands provided carry both values. Those commands, and the one file the customer is meant to run, come from the Claude Console, in the **Connect storage** dialog box under **Create in AWS**.